**Web search tool: no implementation required**

Claude's built-in web search tool differs from other tools in who does the work. With an ordinary tool, the developer writes the code that carries out the action. With web search, Claude handles the entire search process automatically. The developer's only job is to supply a simple schema, a small object that describes the tool and switches it on. The Claude Academy course "Claude with Google Cloud's Vertex AI" shows that schema in Python:

```python
web_search_schema = {
    "type": "web_search_20250305",
    "name": "web_search",
    "max_uses": 5
}
```